**A scheme-less git address used to pass our `hostPattern` allowlist on an older Claude Code build. After upgrading it's refused. Bug?**

It's most likely the current rule at work. For a `git` marketplace source without a scheme, Claude Code finds a host only in git's `user@host:path` SSH form, such as `git@git.example.com:tools/plugins.git`. Any other scheme-less form has no host, so no `hostPattern` regex in the `strictKnownMarketplaces` allowlist matches it. Before v2.1.234, that allowlist's `hostPattern` also matched some forms that git doesn't treat as SSH addresses.

The blocklist behaves differently: a `blockedMarketplaces` `hostPattern` takes a host from a wider set of forms and can still match such an address. To be matchable in the allowlist, use an `https://` or `ssh://` URL or the `user@host:path` form.